A genealogy site extracts people and dates from transcribed parish records using structured outputs, the Claude API feature that enforces a schema on the reply. To be precise, its code assembles a fresh schema for each record type it detects and sometimes swaps formats partway through a user's research conversation. Response times are erratic.

Both habits cost seconds. Any new or changed schema has to compile first, a one-time wait, so generating schemas per request keeps paying it. Switching the format mid-conversation has a further cost: it invalidates the prompt cache, which held the earlier part of the conversation.

The fix is stability. The developer writes one fixed schema that covers births, marriages and burials, keeps the tool set the same from request to request, and holds one format from the first turn of a conversation to the last.